**Annotated listing: a TypeScript driver configured for uploads**

Here is how a driver for the beta browser toolset in Anthropic's TypeScript SDK is constructed when Claude needs to upload files. `MyBrowser` is your driver class and must implement the `file_upload` member. `urlPolicy` is your function that vets `navigate` URLs, and `makeConfirm()` returns your approval callable.

```typescript
import { BetaNodeFilePolicy } from "@anthropic-ai/sdk/helpers/beta/toolsets/node";

const browser = new MyBrowser(backend, {
  configs: { file_upload: { enabled: true } },   // (1)
  confirm: makeConfirm(),                        // (2)
  urlPolicy,
  filePolicy: new BetaNodeFilePolicy({           // (3)
    uploadRoots: ["/task/uploads"],              // (4)
    downloadDir: "/task/downloads",              // (5)
    exposeDownloadPaths: false                   // (6)
  })
});
```

1. `file_upload` starts disabled, so it must be switched on.
2. Enabling `file_upload` requires a `confirm` callable.
3. Line 1 alone accomplishes little. If `filePolicy` is absent, any upload naming a path or a document ID is refused. The Python counterpart is `BetaLocalFilePolicy`. Either one guards only a browser sharing the filesystem of the process running the SDK.
4. Use a single directory containing nothing but the task's files. Each upload path is resolved with symlinks followed, and a result outside the roots is refused.
5. A download directory that equals an upload root, sits within one, or encloses one triggers a configuration error. A symlink can slip past that check, so make sure no link makes the directories overlap.
6. With `false`, a download's `path` stays out of the state report. It appears only when this flag is true and the file lies inside `downloadDir`. Failures can leak too: give a `download_failed` state change a fixed phrase as its `error`, since exception text may include the path or URL.